**`MCP server <name> is blocked by enterprise managed policy`**

This Claude Code message means that a setting restricting MCP (Model Context Protocol) servers blocks the named server, so Claude Code refuses to connect it. It appears after one of two actions in the `/mcp` menu: selecting **Reconnect** on a server, or turning a disabled server back on.

```text
MCP server <name> is blocked by enterprise managed policy
```

The `<name>` placeholder stands for the server you tried to connect.